A tabletop-game rules helper on Claude Haiku 4.5 has a test that fails at random. The test sends a tricky rules question with a reasoning allowance of 8,000 tokens and asserts that roughly 8,000 get used. Some runs use far fewer. The developer has also been treating the 8,000 as the request's safety ceiling.

Both assumptions misread extended thinking, the deprecated setting that pairs `thinking.type: "enabled"` with `budget_tokens`. The budget is a target and not a cap. Claude Haiku 4.5 can stop well short of it, so a low count is normal and the assertion should go.

For a firm ceiling, the developer should rely on `max_tokens`, the only hard limit. The budget has to stay below `max_tokens` so that the answer has room, and `usage.output_tokens_details.thinking_tokens` in the response reports what was really used.